A team that wants to ask in a channel how large a cohort is, how a funnel converts, what retention looks like, how events break down by segment, or what one user did recently can get those answers from Claude. The requests go out under a credential that belongs to Claude on the organization's behalf rather than to any team member. The Claude Tag feature that makes this possible is the Amplitude connector, and it answers only in channels where it has been turned on.